The Allow once / Deny card is how Claude Tag asks for approval in Slack since the release of October 14, 2026. If a connector action needs a user's approval, Claude posts this card in the thread instead of refusing. The card is private to that user, and other people in the thread only see that Claude is waiting on them. Anthropic shipped the change alongside beta support for Slack Connect channels.